**Q: What can I learn about a mounted S3 folder from the session object on Bedrock Managed Agents?**

Each `s3_mount` entry in the `resources` array of an Amazon Bedrock Managed Agents session response (beta) describes one S3 folder mounted into the sandbox. `mount_path` says where the folder is mounted in the sandbox, and `region` is the AWS Region of the bucket. `is_output` is a boolean for whether the agent writes finished work there. `description` says what the folder holds and `instructions` says how the agent should use it; each of those two is null if unset. An excerpt from the example response shows them:

```json
{
  "type": "s3_mount",
  "mount_path": "/mnt/outputs",
  "region": "us-east-1",
  "is_output": true,
  "description": "The finished claim report",
  "instructions": null
}
```